**Briefing: The Catalyst by Zoho Plugin and Its Four Tools**

*What it is.* The Claude marketplace lists a plugin named Catalyst by Zoho. The listing offers an "Add to Claude" link and sums up the plugin in a short tagline, "Build, deploy and host apps."

*What the listing calls it.* Although the plugin is offered for adding to Claude, its descriptive text refers to it as "the Codex plugin." Under that name, the listing says that the plugin helps developers use Catalyst services directly from their coding workflow. The audience that the listing names is developers, and the setting that it names is the workflow in which they write code.

*Which tools it has.* Four tools are listed for the plugin, in this order:

- `ZohoMCP_executeTool`
- `ZohoMCP_getFeatures`
- `ZohoMCP_getSchema`
- `ZohoMCP_listTools`

All four names begin with the prefix `ZohoMCP_`. After the prefix come `executeTool`, `getFeatures`, `getSchema`, and `listTools`, each written with a lowercase first word and a capitalized second word. Two of the four, `ZohoMCP_getFeatures` and `ZohoMCP_getSchema`, use the verb "get," while the other two use "execute" and "list."

*Names to keep straight.* Three labels appear together on the listing. Catalyst by Zoho is the title of the marketplace entry, "the Codex plugin" is the phrase that the description uses for the plugin, and `ZohoMCP_` is the prefix on each of its tool names.